**Q: Who signs the credential when an Azure app uses Workload Identity Federation with Claude? Azure or Anthropic?**

Each side issues one token. With Workload Identity Federation (WIF), Microsoft Entra ID is the issuer of the credential your workload starts with: a JSON Web Token (JWT) that identifies the workload. Your workload presents that Entra-issued JWT to Anthropic and receives a short-lived Anthropic access token in exchange, which it then uses with the Claude API.

The arrangement is the same on every Azure platform. You register a token audience in your Entra tenant, set up an identity for the workload, configure Anthropic to accept the tenant's Entra issuer and the token's claims, and exchange tokens at runtime.